Where does Anthropic explain how to call Claude with InvokeModel or Converse? Those two Amazon Bedrock APIs are served by the `bedrock-runtime` endpoint, where models such as Claude Haiku 4.5 are addressed with Bedrock-style model IDs. A developer looking for guidance on this route will find it in the Claude Platform documentation at https://platform.claude.com/docs/en/build-with-claude/claude-on-amazon-bedrock-legacy, a URL that ends in `claude-on-amazon-bedrock-legacy`.